**How much does a vault credential rotation restate?**

Creating an OAuth credential for an MCP server in a Claude Managed Agents vault (beta) involves the server URL, token endpoint, client ID, scope and client secret. Anthropic's rotation example for the Java SDK leaves all five out. It carries just the replacement access token, its new expiry and the replacement refresh token, set with `accessToken`, `expiresAt` and `refreshToken`.

```java
client.beta().vaults().credentials().update(credential.id(),
    CredentialUpdateParams.builder()
        .vaultId(vault.id())
        .auth(BetaManagedAgentsMcpOAuthUpdateParams.builder()
            .accessToken("xoxp-new-...")
            .expiresAt(OffsetDateTime.parse("2026-05-15T00:00:00Z"))
            .refresh(BetaManagedAgentsMcpOAuthRefreshUpdateParams.builder()
                .refreshToken("xoxe-1-new-...")
                .build())
            .build())
        .build());
```